**Reading an eval trace: one tool call, turn by turn**

An eval built with `/claude-api build-eval` for a Claude-powered app records the full conversation of every test case in a trace file named `traces/<id>_rep<k>.json`, where `<id>` identifies the case and `<k>` the repetition. The file is a JSON list of turns. Here is the trace of a trading assistant answering a price question:

```json
[
  {"role": "system", "content": "You are a helpful trading assistant."},
  {"role": "user", "content": "What's AAPL trading at?"},
  {"role": "tool_call", "name": "get_quote",
   "content": "{\n  \"symbol\": \"AAPL\"\n}",
   "thinking": "Need the current price."},
  {"role": "tool_result", "content": "{\"price\": 187.42}"},
  {"role": "assistant", "content": "AAPL is trading at $187.42."}
]
```

The third entry shows how tool use is stored. The call is a turn of its own with the role `tool_call`. Its `name` is the tool, `get_quote`, and its `content` is a string containing the arguments as pretty-printed JSON. The `thinking` field is optional and carries the reasoning that came just before the call. The fourth entry, with the role `tool_result`, holds what the tool returned, again as a string.

Text turns cover this example, but some flows handle images, screenshots or generated files. Those are saved as separate sidecar files and referenced through the structured `attachments` slot, which lets the eval report display them inline. An output artifact is referenced from the trace turn. An input artifact is referenced from the case's row in `results.jsonl`, the per-case results file.

The report builder depends on these transcripts. When a trace is absent, the report offers no click-through from the case to its conversation, and nobody can audit the app's behaviour on that case.